"Claude Agent" and "Claude" are both allowed menu labels for products built on Claude Managed Agents (beta), but they carry different notes in the branding guidelines. The two-word form, "Claude Agent", is the preferred wording for dropdown menus. The one-word form, "Claude", is permitted when it sits within a menu that is already labeled "Agents". A partner deciding between them should check the menu's label: if it does not read "Agents", the condition attached to the short form is not met.